**"Claude isn't on in this channel yet"**

A notice starting with these words can appear when you mention `@Claude` in a Slack channel after inviting it. It means setup of Claude Tag, the feature that lets Claude answer in Slack, hasn't been finished. The fix requires your Claude admin, meaning whoever manages your organization's Claude account at claude.ai. That person is often not your Slack administrator.